# Design note: what reaches the user when a Claude Agent SDK subagent finishes

In a Claude Agent SDK application, a subagent is a separate agent instance, and the parent is the agent that spawned it. A subagent's intermediate tool calls and results stay in its own conversation, and its final report is what goes back to the parent. Four behaviors matter when designing output and logging around that handoff.

**The report is scanned first.** With Claude Code v2.1.210 and later, the final report is checked for instruction-shaped patterns before the parent reads it.

**The parent may condense it.** Receiving the report doesn't oblige the parent to repeat it, and its own response can be a summary. If users need the exact text, the request belongs in the main `query()` call, in either the `prompt` parameter or the `systemPrompt` option. A prompt could read:

```text
Use the code-reviewer agent to review this codebase, and include its report verbatim in your response.
```

**API errors aren't reports.** When a rate limit or another API error ends a subagent early, that error is never delivered as the subagent's result.

**Origin is marked in the stream.** Messages that come from within a subagent's context include `parent_tool_use_id`. A log can use this field to label subagent activity, as this Python check inside the message loop does:

```python
if hasattr(message, "parent_tool_use_id") and message.parent_tool_use_id:
    print("  (running inside subagent)")
```